Claude 3 Haiku was the Claude model that Perplexity, a conversational answer engine, used in its free tier. Anthropic's customer story about Perplexity described Claude 3 Haiku as the fastest and most cost-effective model for its intelligence category. According to that story, the model allowed Perplexity to offer free users a high-quality experience without affecting the company's financial sustainability.